Adspirer, an advertising plugin in the Claude marketplace, creates campaigns when the user asks for them conversationally. Its listing offers two example prompts. The first states a product, a target location and a daily budget: "Create a Google Performance Max campaign for luxury watches targeting New York with a $50/day budget". The second names a job role and an industry: "Set up a LinkedIn sponsored content campaign targeting CFOs in the finance industry."